**The exit side of a gateway as the capture point**

A gateway, proxy or model router is any layer that Claude API requests cross after application code has assembled them. Such a layer is able to rewrite the system prompt, the tools or the message history. Those three parts are what the preserved-thinking check compares on models including Claude Mythos 5.2 and Claude Haiku 5.5. When capturing requests to diagnose lost reasoning, record them as they leave the layer, so that its rewrites appear in the capture.